After `storage_not_approved` or a sibling approval code (`human_review_exemption_not_approved`, `access_transparency_not_approved`) comes back with status 400 from a workspace with Enterprise Frontier Safeguards (EFS) on, two causes concern the request itself. It may lack an approved user profile ID, so the platform checks that the request carries one. It may also be the platform's own request, and a platform on Claude Platform shouldn't send those through that workspace.